Mei Ling develops a budgeting app. Her code sends every call from Claude through one executor, including the calls in which Claude only asks what capabilities exist. The Claude Cookbook recipe "Tool search with embeddings" (November 24, 2025; Python SDK, `claude-sonnet-5-5`, beta header `advanced-tool-use-2025-11-20`) separates the two by tool name. A call to `tool_search`, the discovery tool, is answered with `tool_reference` blocks that name matching tools. Any other tool is executed by the application and answered with a JSON string:

```python
if tool_name == "tool_search":
    content = handle_tool_search(tool_input["query"], tool_input.get("top_k", 5))
else:
    content = mock_tool_execution(tool_name, tool_input)
tool_results.append(
    {"type": "tool_result", "tool_use_id": tool_use_id, "content": content}
)
```

Both helpers belong to the application. `handle_tool_search` runs the semantic search, and `mock_tool_execution` is a demonstration stand-in that Mei Ling replaces with real service calls.